Timing for background compaction, a beta feature of the Claude API, depends on the space left in the context window. Requesting the summary does not shrink anything by itself. Until the swap puts the compaction block in place of the summarized messages, each new turn is added to the full history and sent with it. The compaction request therefore has to start early enough that the context window can still hold the turns that arrive while the summary is being written.